A greenhouse controller lets its agent request that the irrigation valves be opened, and the developer's Java handler opens them the moment a request arrives. That handler is missing a step.

In Claude Managed Agents, a function like this is a custom tool: the session emits an `agent.custom_tool_use` event, the client's code does the work and sends back the result. Before doing anything, the client checks the event's `evaluated_permission`.

If the value is `ask`, the call must be confirmed first, and the tool runs only afterwards. If the value is `deny`, the client does two things less: it never runs the tool, and it never sends an answer for that call. For the greenhouse, a denied request means the valves stay shut and no `BetaManagedAgentsUserCustomToolResultEventParams` event goes out for it.